A meetup organizer wants a short, playful exercise that gets developers building cloud-run agents in under an hour, and she wonders whether she could send in fixes if she finds bugs. Agent Battle, subtitled "Claude plays Minecraft", matches the time slot: it is a 45-minute hands-on workshop on Claude Managed Agents. It sits in the `agent-battle` directory of `anthropics/cwc-workshops`, Anthropic's GitHub repository of materials from its Code with Claude workshops.

```bash
git clone https://github.com/anthropics/cwc-workshops
cd cwc-workshops/agent-battle
```

Her pull requests have nowhere to go, though. Agent Battle is labeled a workshop demo that is not maintained and does not accept contributions. If she finds a security issue, she can report it to security@anthropic.com, and Anthropic does not commit to fixes or timelines.